Halfway through a cooking session, a recipe app inserts an instruction telling Claude to give all quantities in metric units. Much later the app condenses the chat to save room, and the instruction no longer seems to be in force.

The cause is how on-demand compaction (Claude API beta, header `compact-2026-09-04`) treats mid-conversation system messages. The app's instruction was a `role: "system"` entry inside `messages`. A request with the `compaction` parameter returns one summary block that replaces a range of messages, and system messages within that range are summarized along with everything else. Once the block stands in their place, their text instructions stop applying.

If metric units still matter, the app states the rule again in a fresh `role: "system"` message, placed right after the next new `user` turn and kept in the history afterward.